**Annotated trace: two threads reach a Managed Agents budget**

The trace below comes from a Claude Managed Agents (beta) session with two threads and a budget of `"50"`, which is 50 US cents of list cost (consumption priced at public list rates).

```
session.thread_status_idle   stop_reason: budget_reached   (thread A)
session.thread_status_idle   stop_reason: end_turn         (thread B)
session.usage                list cost reported: 53 cents
session.status_idle          stop_reason: budget_reached
```

*Line 1.* The platform checks consumed list cost before every model request. Thread A was about to make another one, the total had reached the cap, and the thread paused.

*Line 2.* Thread B's last request carried the total over the cap and also finished its turn, so the thread's own event says `end_turn`. Thread events can mislead in this way, which makes the session-level `stop_reason` the value to trust.

*Line 3.* The usage event gives cumulative usage and list cost. Reading 53 against a cap of 50 is expected and is no billing error: enforcement happens between requests, and a request admitted under the cap runs to completion.

*Line 4.* The session's idle event always comes directly after the usage event. The order of thread idle events, then usage, then session idle is fixed. Had workflow runs been open, each one not already idle would also have received a `workflow_run.status_idle` event.

Nothing in the trace marks an ending. The session is idle with its history and sandbox intact, and an update that changes or removes the budget picks up the work that the budget paused.